Fifteen minutes in `running` status cost $0.02 USD in Claude Managed Agents, because time is measured to the millisecond at $0.08 per session-hour. Code that the agent executes during that quarter hour brings no separate container-hour charge. The line item behind this is session runtime, which replaces the code execution container-hour billing model for Managed Agents. The rate holds everywhere Anthropic's published rates apply, which excludes Amazon Bedrock, where AWS does the billing.